**Q: My workshop SRE agent jumps straight to guesses and barely looks at what shipped recently. Any prompt lines worth trying?**

The SRE agent breakout in Anthropic's `agent-sdk-workshop` suggests two system prompt additions that address this. The first forces timeline-first reasoning:

```text
Always establish a timeline before hypothesizing. What happened, in what order?
```

The second biases the agent toward deploys:

```text
When in doubt, suspect the most recent deploy.
```

Both fit the mock checkout incident, where the alerts lead to a deploy at 11:42 and an error spike at 12:03. They are offered as things to try, so rerun the investigation after each change and see whether the agent commits to runbook RB-001 and a rollback recommendation.